A downloadable PDF that sizes up a brand's advertising is one of the outputs available in Claude through a marketplace plugin. The competitive brief sets out the brand's longevity curve, its top hooks, its longest-running winning ads, and its mix of formats, along with a verdict on positioning. Such a brief can be produced for any brand by the AdWhispr Ads plugin.